Hikers using a trail-guide app load a park's full handbook and then ask Claude Opus 5.5 questions. Some ask in quick bursts; others come back after half an hour. The developer wants to keep the handbook ready for reuse and needs to know what storing it costs.

Prompt caching bills that first storage step as a cache write, priced against the model's base input rate. Two durations exist:

- A 5-minute cache costs 1.25x base input and saves money after one read.
- A 1-hour cache costs 2x base input and saves money after two reads.

On Claude Opus 5.5, where base input is $4 per million tokens, those writes cost $5 and $8. Quick bursts suit the 5-minute option. Returning hikers need the 1-hour option, which pays off once the handbook is read twice. Read prices vary by model; Opus 5.5 charges $0.20 per million tokens.